Every morning Wei exports screenshots of a sales dashboard for regional managers who have no login to the underlying database. He would like them to get fresh results themselves.

Live sharing for Data artifacts fits this. An editor can let viewers in the organization run a Data artifact's queries with the editor's connector access, and those viewers see the results without their own access to the data source. His administrator can check availability through the Compliance API: `GET /v1/compliance/organizations/{organization_id}/settings` returns the boolean `claude_data_live_sharing_enabled`, whose admin setting is "Live sharing", under "Data". True does not guarantee that the feature works, because Access Transparency or organization-wide zero data retention might block it even then. The same response always includes `access_transparency_enabled`, which reports whether Access Transparency is on for the whole organization.